**Denying spend limit increase requests in Claude Enterprise**

A spend limit caps how much a member of a Claude Enterprise organization can spend in usage credits over a recurring period. Members can ask for a higher limit, and each ask becomes a spend limit increase request whose ID begins with `slir_`. The Claude Enterprise Admin API, in public beta for Enterprise organizations that have usage credits enabled, declines a pending request through this endpoint:

`POST /v1/organizations/spend_limit_increase_requests/{spend_limit_increase_request_id}/deny`

The caller passes an Admin API key in the `x-api-key` header, and that key must carry the `write:spend_limits` scope. A successful call returns a SpendLimitIncreaseRequest object whose status is `denied`.

The request body has a single field, and it is optional. `suppress_notification` is a boolean that defaults to `false`. Setting it to `true` stops Anthropic from emailing the member that the request was denied. The following call denies a request without that email:

```bash
curl -X POST "https://api.anthropic.com/v1/organizations/spend_limit_increase_requests/slir_01AbCdEfGhIjKlMnOpQrSt/deny" \
-H "x-api-key: $ANTHROPIC_ADMIN_KEY" \
-H "content-type: application/json" \
-d '{"suppress_notification": true}'
```

Denial is idempotent on the `denied` status, meaning that repeating it on a request already in that status succeeds. If the command above runs a second time against the same request, the API answers with status 200 and the existing resource instead of an error. The idempotency covers only requests that were denied; a request that was approved cannot be denied afterward, and that attempt is rejected.